**Does the event stream stay open for as long as the agent is working?**

*I'm planning long jobs on a self-hosted Claude Managed Agents server, and I've been assuming that one stream from the Python SDK lasts until the turn is over. Safe assumption?*

Not for work with long quiet stretches. Your server can close a session's event stream after 10 minutes with no events, and it can do so even while the agent is working. A closed stream therefore doesn't show that the turn has ended.

A simple `for event in stream` loop over `client.beta.sessions.events.stream(session_id)` doesn't reconnect after such a close, so reconnection is logic that you add. A newly opened stream delivers only the events that come after it opens, so your reconnect code must also account for events sent during the gap.